Ingrid administers developer machines at a company that runs its own token service. The Google Cloud credential files her developers use with Claude Code refer to that internal host, which isn't one of Google's.

`CLAUDE_CODE_GOOGLE_CREDENTIAL_HOSTS` lists the hosts besides Google's that Claude Code accepts in a Google Cloud credential file. Entries are separated by commas, and each one is written as `host` or `host:port`:

```bash
export CLAUDE_CODE_GOOGLE_CREDENTIAL_HOSTS="tokens.example.com,auth.example.com:8443"
claude
```

A host should go on the list only when it is the company's own token service. The variable is set in the environment that starts Claude Code or in endpoint-managed settings, which suits Ingrid's fleet of machines. It requires Claude Code v2.1.341 or later.